A Claude Opus 5.5 orchestrator with Claude Haiku 5.5 subagents, both at `medium` effort, was tested on Anthropic's internal coding benchmark on Claude Managed Agents. With no added prompt it passed 68.8% of attempts at $3.35 USD per attempt, 30% cheaper and 3.3 percentage points below Claude Opus 5.5 alone at `medium`. With a 113-word delegation prompt as the orchestrator's system prompt, it passed 67.9% at $3.27 USD, which is 32% cheaper and 4.2 points below.